Which sample should a developer at a comedy club chain open first? Her customers need seats held briefly, a way to queue for sold-out shows, and honest totals.

Claude for commerce, an open-source reference blueprint for commerce agents on Claude, includes four runnable examples, each with a customer storefront over fictional data:

| Vertical | Storefront |
| --- | --- |
| Entertainment | Timed holds, waitlists, transfers, a venue map, all-in fee disclosures |
| Travel | Date-bound inventory, an itinerary component |
| Telecom | Account context, a plan matrix, server-authored fee disclosures |
| Retail | Search, comparison, plans, cart, checkout, and memory over the built-in components |

The entertainment storefront matches her list: timed holds for seats, waitlists for full nights, and all-in fee disclosures for totals. The retail example shows her the built-in components. Either is code to fork and adapt.